**Our identity provider issues 12-hour JWTs. Will those work with a Claude API federation issuer on default settings?**

They exceed the default limit. A federation issuer's `max_jwt_lifetime_seconds` is the maximum allowed spread between an assertion's `iat` and `exp` claims, and it defaults to 3600 seconds (1 hour). It accepts values from 1 to 176400 seconds, or up to 49 hours, so you can raise it in the `POST /v1/organizations/federation_issuers` body:

```json
{
  "issuer_url": "https://idp.example.com",
  "name": "company-idp",
  "max_jwt_lifetime_seconds": 43200
}
```

Check the claims in your tokens too. Assertions must carry both `iat` and `exp`, and one with a missing `iat` is rejected.